**Side effects to rule out before changing a self-hosted Claude Managed Agents deployment**

Some configuration work on a self-hosted Claude Managed Agents server changes things that the operator never meant to touch. Four cases deserve a check in advance.

| Action | Unintended result | Prevention |
| --- | --- | --- |
| Running `helm upgrade` from a newer archive to apply a setting | Servers and database can be upgraded without the backup an upgrade calls for | Use the installed release's archive |
| Omitting a values file or `--set` value | Helm can drop it | Pass everything the servers use now |
| Leaving text such as `0123` unquoted in the settings file | Helm might alter it with no error, or the server might not start | Write `"0123"` |
| Upgrading a Docker Compose stack | `docker-compose.yml` is replaced | Redo your edits before starting the new stack |

The first row follows from how the server Helm chart chooses an image: without `image.tag` or `image.reference` in your values, it deploys the image of the release that the chart came with. The quoting rule in the third row covers text that looks like a boolean as well. The edits in the last row are the variable names added to the `cma-server` service's `environment:` list and the lines added to `x-server-mounts`.

On Kubernetes, the full sequence for a settings change starts in the installed archive's top directory, with your values files and `--set` values added to the first command:

```bash
helm upgrade cma-server kubernetes/server/chart --namespace cma-server --wait
kubectl -n cma-server rollout restart deployment -l anthropic.com/role=server
kubectl -n cma-server rollout status deployment -l anthropic.com/role=server --timeout=5m
```